# Troubleshooting: a connector's skill is missing or won't load in a Claude chat

This entry is for developers whose MCP server gives Claude skills through the Skills extension and is used as a connector.

**No skills appear after the move to MCP revision 2026-07-28.** Once a connector starts serving that revision, its skills can take a day to show.

**A newly added skill isn't offered.** A changed skill list can take hours to show in chats.

**An edited skill doesn't load.** A scan may be running. Anthropic scans skills from directory connectors and from custom connectors in Enterprise organizations with security scanning turned on. For these connectors, any changed, added, or removed file creates a new version of the skill. Claude's attempt to load that version starts the scan, which fetches the listed files from your server. The version is unavailable until the scan ends, and that can take several minutes. The scan can also block the version.

**The skill loaded from a custom connector, but you doubt it meets the scan limits.** That load doesn't settle the question. Claude skips the limits on scanned skills (time, files, and paths) for a custom connector unless your Enterprise organization has security scanning turned on. Check those limits yourself.

**To confirm the connector path works,** add the server as a custom connector, open a new chat that loads skills, and ask Claude to use the skill, allowing it if Claude asks. Your server should receive `skills/get`. Some chats don't load skills: chats outside the unified Claude experience, chats without a supported model, most chats with **Auto** selected, and chats in organizations with a compliance setting such as HIPAA.